Nobody at the architecture firm can say which outside services Claude can reach from Slack. A script loaded some keys, a colleague added others by hand in claude.ai, and that colleague's notes are gone.

Listing the credentials of the Claude Tag Bundle rebuilds the picture. The Claude Tag API (beta, Claude Enterprise organizations only) returns them as a paginated list, newest first, and the list includes credentials that people added outside the API, such as in claude.ai. With the Python SDK:

```python
import anthropic

client = anthropic.Anthropic()

credentials = client.beta.organization.claude_tag.bundles.credentials.list(
    "capp_011CZkZjLP1cWxj5EtMmdgbq"
)
for credential in credentials:
    print(credential.id, credential.display_name)
```

The loop fetches further pages automatically. The same call is the way to find a credential's ID. It needs an Enterprise Admin API key with the `read:claude_tag` scope, and it never returns secrets.